A calendar reminder pops up on a museum developer's phone each morning: start the agent that checks exhibit listings. When she is on leave, the check simply doesn't happen, and the curators now want a dozen more jobs like it.

Claude Managed Agents covers this with a scheduled deployment, a beta feature that lets an agent start sessions autonomously on a cron schedule. No person has to launch each session, so the listings get checked on a predictable cadence. She creates the deployment through the Deployments API, part of the Claude API, using the beta header `managed-agents-2026-04-01`.

A dozen more jobs fit comfortably. Each organization can have at most 1,000 scheduled deployments, and an organization that needs a higher number should contact Anthropic support.